**Explicit `effort` as a best practice**

Setting `effort` explicitly is the first recommendation for Claude's token-spend control. The reason is that the default level varies from one Claude model to another, so an unset value does not mean the same thing everywhere. A suitable starting level depends on the model and on the workload together. Claude Sonnet 4.6 shows the gap: it defaults to `high`, yet `medium` is the recommended level for most applications on that model.